**Q: I saw something called "Kotlin LSP" in the Claude plugin marketplace. What is it for?**

Kotlin LSP is a plugin for Claude Code that supplies a Kotlin language server. LSP refers to the kind of language server tooling that gives an editor or coding tool an understanding of a programming language, and in this case the language is Kotlin. The marketplace listing sums up the plugin's purpose in three parts: code intelligence, refactoring and analysis. If you use Claude Code on a Kotlin codebase, Kotlin LSP is the marketplace plugin aimed at those three jobs. It is built on JetBrains' official Kotlin Language Server and covers both `.kt` source files and `.kts` script files.